**Q: I'm not a programmer, and my worry is that once my chat with Claude is over, I'll be left with a Bubble app full of code I can't read. Isn't that what happens?**

That isn't how Bubble describes it. Bubble calls itself a fully visual app builder and says "No code required." Everything Claude builds through the Bubble MCP, the beta connection between Claude and your Bubble account, stays visible and editable in the Bubble editor. There you can read your app's logic as plain-language steps and fix whatever is off yourself. Bubble's listing in the Claude marketplace also says you can keep changing the app long after the chat ends.